**Q: New admin here. How am I supposed to work out which Claude Office add-in settings are company-wide and which are per person?**

You aren't expected to map it yourself. Step 3 of the `claude-for-msft-365-install` setup wizard tells Claude to ask concrete questions for your path:

- **Gateway:** one URL for everyone? One token, or a token per user?
- **Vertex:** the same project for everyone? The same region, or do some users need a different one for data residency?
- **Bedrock:** the same role for everyone, or team-specific roles?

If nothing varies, everything goes into the manifest and the per-user config step (Step 5) is skipped. If something is unique per user, such as a gateway token, that key goes to Step 5 and the rest goes to the manifest. Claude writes the split into the setup log.